**Our documents carry Microsoft Purview labels. When someone uploads one to Claude, is the label visible anywhere in the API?**

Yes, through the Compliance API. Microsoft Purview sensitivity labels, also called MIP labels, are in beta for Claude Enterprise organizations as of December 9, 2026.

They show up in more than one place. The Activity Feed shows the labels of files that members upload to a chat or to a project. The file metadata endpoint and the chat messages endpoint can return labels too, for files in chats. So for uploads to a project, look in the Activity Feed, and for files in a chat you can use any of the three.